A `"succeeded"` result from the Claude API's Message Batches API carries the response message at `result.result.message` in the Anthropic Python SDK. The message's `content` is a sequence of blocks, so the code picks the first block whose `type` is `"text"` and falls back to an empty string when there is none. `message_batch` is the object returned when the batch was created.

```python
import anthropic

client = anthropic.Anthropic()

for result in client.messages.batches.results(message_batch.id):
    if result.result.type == "succeeded":
        msg = result.result.message
        text = next((b.text for b in msg.content if b.type == "text"), "")
        print(f"[{result.custom_id}] {text[:100]}")
```